An online tutoring vendor serves Claude Sonnet 5 to schools through Amazon Bedrock (bedrock-runtime). One school network asks to hold its own safety data, and the developer hopes to enable this without touching the model choice.

What fits the request is Enterprise Frontier Safeguards (EFS) for customer traffic, which keeps eligible customers' safety data in a bucket held by the vendor or the customer. On Amazon Bedrock (bedrock-runtime), however, it is in beta on the Messages API for three models only: Claude Fable 5.2, Claude Fable 5.1 and Claude Fable 5. No Opus, Sonnet or Haiku model is listed there.

To stay on Bedrock, the vendor would move that traffic to one of the Fable models and follow the Amazon Bedrock steps to apply and set up EFS. To keep Claude Sonnet 5, it would need another platform, such as the Claude API, which lists that model.